An author of a Claude Code skill, which is guidance written once and read by Claude Code on matching requests, may want to approve tools ahead of time. Claude Academy covers this in "Introduction to agent skills", pairing it with the writing of effective skill descriptions. The setting that pre-approves tools for a skill is `allowed-tools`.